Signing out, deleting the Claude app, or taking a Claude-made widget off your iPhone or iPad Home Screen may leave its content runs going. Deleting the widget itself stops them, unless the task belongs to a project or you created it on your own. You can also ask Claude to stop the runs, or go to Scheduled and delete the widget's scheduled task there. This applies to custom widgets in Claude for iOS, a beta for Pro, Max, and Ultra plans.